Three entries in the Claude Code prompt library investigate code ahead of a change. "Check what breaks before you delete" asks about the impact of a removal, "Scope a change before you start" asks which files a feature would involve, and "Trace how code evolved" reads a file's commit history. In that order:

```text
what would break if I deleted the retryWithBackoff helper?
```

```text
which files would I need to touch to add a dark mode toggle to settings?
```

```text
look through the commit history of internal/auth/session.go and summarize how it evolved and why
```

Substitute your own helper, feature and file path.